The people-report skill in Anthropic's human-resources plugin (knowledge-work-plugins repository) defines four report types. Headcount gives a current org snapshot by team, location, level and tenure. Attrition is a turnover analysis that separates voluntary from involuntary departures, breaks them down by team and shows trends. Diversity covers representation metrics by level, team and pipeline. Org Health looks at span of control, management layers, team sizes and flight risk.